Coverage across linked organizations in Claude Enterprise is uneven for an audit key that spans all of them. Every linked organization's Compliance API can be read, while plugin data comes only from those organizations with access to the Plugins API. A freshly created Enterprise Admin API key gets none of this cross-organization view and sees just the organization it was made in. These rules describe the `read:org_audit` scope.